Per-request middleware in the Anthropic SDKs is an interceptor added to a single call without changing the client. In all the SDKs except the C# SDK, it is placed after the middleware already on the client, so the client's middleware wraps it. In this Python example, `logging_middleware` is the outer layer and `timing_middleware` is the inner one (both are your own functions):

```python
client = Anthropic(middleware=[logging_middleware])

message = client.with_middleware(timing_middleware).messages.create(
    model="claude-opus-5-6",
    max_tokens=1024,
    messages=[{"role": "user", "content": "Hello, Claude"}],
)
```